**MCP tunnels and Claude Console roles**

MCP tunnels have two levels of access in the Claude Console: viewing and creating. The User, Claude Code User, Limited Developer, Developer, and Billing roles can all view MCP tunnels. Creating them is a permission of the Admin role, which can also perform all actions available to the User, Developer, and Billing roles.